**Q: I'm working through the customer-managed key instructions to prepare for Enterprise Frontier Safeguards. They have several tabs and end with attaching the key. Do I follow them all the way through?**

Not to the end. For Enterprise Frontier Safeguards (EFS, in beta) on Claude Models on Google Cloud (Anthropic managed), use the **Claude Platform** tab and stop before **Attach the key to a workspace**. At that point you have created the key in Google Cloud KMS and registered it with Anthropic under **Encryption keys**, on the Claude Console's Data retention page with **Organization** selected. Attaching comes later, while you turn on EFS.

Make it a separate key, too. Your bucket gets its own key when it's created, and the customer-managed key should be a different one.